One user question, two model calls: that is what happens in a home-gardening advice app when `claude-sonnet-5-6` declines a request and the app's code resends it to a different Claude model. The developer's cost tracker stores one price per question and overwrites the first attempt with the second.

On Claude Platform, that resend is a fallback, and the tracker should add the attempts. A retry on another model is a separate charge at that model's prices, and it comes on top of any charge for the refusal. When the refusal was billed, such as one that came partway through the response, the question costs the Claude Sonnet 5.6 attempt plus the retry. When the refusal was unbilled, only the retry is charged.

The developer switches to one row per attempt, each priced by the model that ran it. This holds on every platform.